To learn how a technology portfolio did overall and how its holdings fared against a benchmark, a user can ask Claude for two calculations. One is the weighted average portfolio return for each time period, with position sizes as the weights. The other sets each holding's total return beside the returns of the NASDAQ-100 index. Both requests belong to the Analyze phase, the second of three phases in the portfolio performance review workflow that Claude Academy describes for financial analysis with Claude.